**An identity vendor engineer wants a seat at the table**

Priya works on an identity-provider product. Customers keep asking her team how it should work with Model Context Protocol (MCP) servers, and she assumes that shaping MCP's approach to tokens and scopes takes an invitation or an application.

It takes neither. The MCP Authorization Interest Group, known as the Auth IG, is open to anyone. Priya needs no formal membership and no approval to join its channel, sit in on its calls or contribute. Her background is also one the group actively wants. It particularly seeks three kinds of participants: vendors of identity providers (IdPs), implementers of MCP clients and servers who ship authorization support, and operators who integrate MCP with enterprise IdPs. Priya belongs to the first kind and can begin contributing straight away.